**Whose name goes on the ticket?**

A support manager mentions Claude in a Slack channel and asks it to update an entry in the issue tracker. He hesitates afterward, assuming the change will appear under his own login.

It won't. In channels, Claude Tag acts under service credentials of its own, not under the account of the person who tagged it. The identity depends on where the work happens:

- **Slack:** the Claude app.
- **Code work:** the Claude GitHub App.
- **Every other connected tool:** a service account whose credential is held by a connector, the connection an Owner or Claude Tag admin adds for that tool.

The tracker update is therefore attributable to the service account behind the tracker's connector. A separate case applies when a user allows Claude to use their personal connectors for their own task, which is recorded under that user's name.